A retry policy that treats every Compliance API server error as automatically retryable is too broad. For a 500 Internal Server Error, the status code alone does not settle the question, and the client has to consult the response headers first. The header to check is `x-should-retry`. It also matters for 502, 503, 504 and 529 responses, which are not retried when its value is `false`.